**Q: I thought the tool runner was a black box that only hands back the last message. Do I need my own loop to see what happens in between?**

You don't. In the Anthropic TypeScript SDK, `anthropic.beta.messages.toolRunner()` returns a `BetaToolRunner`, and you can iterate through it to process intermediate messages or control the conversation flow. Awaiting the runner afterward gives the final result.

```ts
const runner = anthropic.beta.messages.toolRunner({
  model: 'claude-sonnet-5-6',
  max_tokens: 1000,
  messages: [{ role: 'user', content: 'What is the weather in San Francisco?' }],
  tools: [weatherTool],
});

for await (const message of runner) {
  console.log(message);
}

console.log(await runner);
```

In this code, `weatherTool` is a runnable tool, such as one built with `betaZodTool`, and each `message` is handled as it arrives.